**Which betas go in the request when I compact and also control what happens to mismatched thinking?**

Two. Compaction on the Claude API uses `compact-2026-09-04`. The `thinking.block_binding.prefix_mismatch_behavior` setting, which decides whether a thinking block that fails the prefix check causes an error or gets dropped, needs its own header, `thinking-binding-controls-2026-08-01`. It is sent in addition to the compaction header, not in place of it. In the Python SDK:

```python
response = client.beta.messages.create(
    model="claude-fable-5-1",
    max_tokens=8192,
    betas=["compact-2026-09-04", "thinking-binding-controls-2026-08-01"],
    thinking={
        "type": "adaptive",
        "block_binding": {"prefix_mismatch_behavior": "error"},
    },
    messages=history,
)
```

The prefix check is how models with preserved thinking, such as Claude Fable 5.1, compare sent-back thinking with the conversation that produced it.